**Speaker guide: who appears in "Advancing Claude for Financial Services"**

Six featured speakers are listed for "Advancing Claude for Financial Services," the on-demand webinar on claude.com about how leading financial services institutions are transforming their operations with Claude. Four come from outside companies and two come from Anthropic.

| Speaker | Title | Company |
|---|---|---|
| Cristina Pieretti | GM & Head of Digital Content & Innovation | Moody's |
| Endri Mani | Managing Director & Head of Commercial Innovation | RBC Capital Markets |
| Andrew Leventhal | Principal Applied AI | The Carlyle Group |
| Josh Street | Chief Information Officer | Amwins |
| Nicholas Lin | Head of Product for Financial Services | Anthropic |
| Eleanor Dorfman | Head of Industries | Anthropic |

Anthropic describes two kinds of viewpoint in the program. Its own leadership gives firsthand perspectives on the future of AI in financial services. Executives at leading financial institutions and Anthropic partners share their experiences of adopting AI, and viewers hear directly from industry leaders on how they are driving AI transformation at scale.

Alongside the speakers, the webinar includes live demonstrations. These show real-time market intelligence, native Excel workflows, and autonomous execution capabilities. A viewer therefore gets three kinds of material: Anthropic's outlook for the sector, adoption accounts from executives, and demonstrations of Claude addressing what Anthropic calls actual challenges faced by teams across the industry.